"Which host do I send these requests to, and where is the machine-readable spec?" asks Tobias, a contractor configuring an HTTP client for a client's Zoom user provisioning script.

The Zoom Plugin's SCIM2 reference, part of Anthropic's knowledge-work-plugins repository on GitHub, answers both questions. According to it, the Zoom SCIM2 API, which manages Zoom users and groups, has the base URL `https://api.zoom.us`. The canonical OpenAPI JSON document is published at https://developers.zoom.us/api-hub/scim2/methods/endpoints.json.

Tobias joins the base URL to an endpoint path to form a full address. Listing users, for example, becomes:

```
GET https://api.zoom.us/scim2/Users
```

When he wants the original definition behind an entry in the plugin's inventory, the `endpoints.json` address is the document that the reference names as its canonical source.